Claude Code Action (`anthropics/claude-code-action`), a GitHub action that lets Claude Code answer questions and implement changes on pull requests and issues, has a manual setup path for the direct Anthropic API. Only a repository admin can complete it. The admin installs the Claude GitHub app from https://github.com/apps/claude on the repository, stores an authentication secret among the repository secrets, and then copies the workflow file `examples/claude.yml` into the repository's `.github/workflows/` directory.